An ad agency's C# service prints a line for each action its campaign agent takes, showing how the action was judged. Now and then the line fails to render because a value that the code counted on is missing.

The service reads events from Claude Managed Agents (beta). Both `agent.tool_use`, for prebuilt tools like bash and file operations, and `agent.mcp_tool_use`, for tools on an MCP server, carry `evaluated_permission`. They usually carry `evaluation` as well, but not always, so the code must tolerate its absence.

In C# and Go, the fields are `EvaluatedPermission` and `Evaluation`. Java and PHP use `evaluatedPermission` for the first one.

These events describe the call and how it was evaluated, not what the tool produced. To print the output, the service listens for `agent.tool_result` for prebuilt tools and `agent.mcp_tool_result` for MCP tools.